# Incident review: 403 errors after swapping a managed policy for a custom one

This illustrative review concerns a service that calls Claude Platform on AWS, the Anthropic-operated Claude API accessed through AWS, and signs its requests with SigV4.

**What happened.** The service ran under the AWS managed policy `AnthropicLimitedAccess`. An engineer replaced it with a custom IAM policy listing only `aws-external-anthropic` actions. Requests then returned a 403 `permission_error`, and the message named an STS action as the one denied.

**Cause.** The platform's gateway calls AWS STS as the requesting principal to obtain a JWT, which it passes to Anthropic. All callers, SigV4 or API key, need `sts:GetWebIdentityToken` and `sts:TagGetWebIdentityToken` for that. `AnthropicLimitedAccess` includes both, as do `AnthropicFullAccess`, `AnthropicReadOnlyAccess` and administrator access. A custom policy has them only if it grants them.

**Fix.** The team added two statements:

```json
[
  {
    "Effect": "Allow",
    "Action": "sts:TagGetWebIdentityToken",
    "Resource": "*"
  },
  {
    "Effect": "Allow",
    "Action": "sts:GetWebIdentityToken",
    "Resource": "*",
    "Condition": {
      "ForAnyValue:StringEquals": {
        "sts:IdentityTokenAudience": [
          "https://api.anthropic.com",
          "https://platform.claude.com"
        ]
      },
      "StringEquals": {
        "aws:CalledViaLast": "aws-external-anthropic.amazonaws.com"
      }
    }
  }
]
```

The condition mirrors what those three managed policies do. A token can be issued only when the gateway is the caller and the token's audience is one of Anthropic's two URLs.

**Follow-up.** A second service on the same custom policy uses an API key rather than SigV4. Besides the STS actions, it needs `aws-external-anthropic:CallWithBearerToken` allowed on `"Resource": "*"`, since that route-less authentication action cannot be tied to a workspace ARN.